Suppose a screenshot tool on a remote Model Context Protocol (MCP) server captures a page with instructions written across it. Through the beta MCP connector in the Messages API, with images enabled by `mcp-client-2026-11-21`, your application has no chance to look at that screenshot before Claude does. Words in the picture can be aimed at changing what Claude does next, which is known as indirect prompt injection. For that reason, an MCP server you don't trust should stay disconnected.